A marathon organiser's results-commentary service, written in Go, already has a function that returns a fresh SPIFFE token as a string. Its developer wants the Claude client to call that function instead of reading a file.

The Anthropic Go SDK (`github.com/anthropics/anthropic-sdk-go/v2`) supports this for Workload Identity Federation with `option.WithFederationTokenProvider`, passed to `anthropic.NewClient`. Its first argument is the token provider, of type `func(ctx context.Context) (string, error)`, here named `fetchJWTSVID`. Its second is an `option.FederationOptions` struct, whose four fields below come from environment variables:

```go
client := anthropic.NewClient(
	option.WithFederationTokenProvider(fetchJWTSVID, option.FederationOptions{
		FederationRuleID: os.Getenv("ANTHROPIC_FEDERATION_RULE_ID"),
		OrganizationID:   os.Getenv("ANTHROPIC_ORGANIZATION_ID"),
		ServiceAccountID: os.Getenv("ANTHROPIC_SERVICE_ACCOUNT_ID"),
		WorkspaceID:      os.Getenv("ANTHROPIC_WORKSPACE_ID"),
	}),
)
```

The SDK calls the provider before each token exchange, so the service always presents an unexpired JWT-SVID, the signed token that carries its SPIFFE ID.